A junior in-house lawyer at a software company is handed a landing page the day before launch and wonders how to sort dozens of sentences into those that matter and those that don't. The marketing-claims-review skill, part of the product-legal plugin in Anthropic's claude-for-legal GitHub repository, gives her a starting frame of five categories: vague or subjective, specific factual, comparative, implied and absolute. She can run it like this:

```
/product-legal:marketing-claims-review
[paste landing page copy]
```

The skill calls the five categories structural patterns that a reviewer should be able to recognize, and it does not treat the label as the verdict. Whether a particular phrase is actionable depends on the rule currently operative in the applicable jurisdiction, the specific substantiation available and the audience. The skill says to research those points before concluding anything.